Task budgets in the Messages API are guidance and carry no enforcement. The value in `output_config.task_budget` (beta, select models) tells a model such as Claude Opus 5.5 how many tokens it has for an agentic loop, and the API does not stop the model when that amount is used up. The model might occasionally go over when interrupting an action would be more disruptive than finishing it. The enforced limit on output remains `max_tokens`, which applies to each request and truncates the response with `stop_reason: "max_tokens"`.